# Decision guide: when Claude Science code hits the limits of its sandbox

Claude Science code on a machine you connected with the **Add compute** command runs in a sandbox. The sandbox helps protect the machine and your data by limiting the files and sites that code can reach. Two options loosen it, for different problems.

**PyTorch is using the CPU, or MLX fails, on an Apple silicon Mac.** This is the default: sandboxed code has no access to the Mac's GPU. The fix is to turn the GPU on.

- In the Claude desktop app, choose **Also let code use your GPU** while turning on **Run directly on this Mac**, toggling that setting off and on if it is already active.
- If the option isn't shown, connect with remote control and agree to the GPU question, plus the restart of Claude Science if asked. Restarting halts running code. Ask Claude in the new chat to verify GPU access.
- On a Mac reached over SSH, ask Claude how to enable the GPU.

The cost is that code can escape the sandbox and act with your full access on that Mac. The option is unavailable when your admin requires a sandbox for Claude Code.

**Code must reach more than the sandbox allows.** You can turn the sandbox off. Code can then do whatever you can on the machine, such as deleting files or sending your passwords and data to anyone, and in **Auto** mode Claude can run it without asking first. An Owner on a Team or Enterprise plan can block this. If the command reports that your admin doesn't allow it, keep the sandbox on or ask an Owner.